After a reorganization, a program officer is moved to a different organization, opens Claude Desktop, and finds all his old chats and projects still listed. An administrator wonders whether she forgot a setting that would have given him a fresh start.

She missed nothing. Claude Desktop on Claude for Government keeps history in the application data directory of the operating system account in use, and it does not divide that history by the organization or tenant the user signs in to. A user moved to another organization, or one who signs in to a second tenant from the same operating system account, sees the same conversations and projects as before.

The `deploymentOrganizationUuid` key separates local data by organization in other Claude Desktop deployments. It does not apply to Claude for Government, so the administrator should leave it out of the configuration profile.